# Troubleshooting: 400 error after upgrading a request that sets `budget_tokens`

**Symptom.** A Claude API request succeeded on Claude Opus 4.6 or Claude Sonnet 4.6. After its model was changed to a Claude 4.7 or later model, it fails with a 400 error. The request contains a setting like this:

```text
thinking: {type: "enabled", budget_tokens: 10000}
```

**Cause.** That setting is extended thinking, where the developer fixes a thinking budget by hand. Claude 4.7 and later models reject `budget_tokens`. In the Java and PHP SDKs the parameter is called `budgetTokens`, and in C# and Go it is `BudgetTokens`.

**Fix.** Switch to adaptive thinking, where Claude determines when and how much to think. Remove the budget and send the following in `thinking` (`Thinking` in C# and Go):

```text
thinking: {type: "adaptive"}
```

Dropping the field entirely also works on models where thinking is always on or on by default.

**What to do with other models in the same codebase.**

| Model | Extended thinking | Action |
| --- | --- | --- |
| Claude 4.7 and later | Returns a 400 error | Move to adaptive thinking |
| Claude Opus 4.6, Claude Sonnet 4.6 | Accepted, but deprecated | Consider moving |
| Claude Mythos Preview | Accepted | Consider moving |
| Claude 4.5 and earlier | The only kind supported | Keep it until you migrate to a more recent model |

A codebase-wide replacement would therefore be a mistake if some calls still target Claude 4.5 or earlier models, since those models have no adaptive thinking.